**The path to your own server can carry data out of a sandbox**

Sandboxes of self-hosted Claude Managed Agents on Kubernetes can reach your server even with the internet blocked. Code that arrives with a key or token of its own for that server can use the connection to store data on it. Pings that bypass network policies and lookups through cluster DNS are further exits, so verify that pings are dropped and that sandboxes are kept off cluster DNS before real work begins. All of this concerns `egress.mode: closed`, whose remaining limits are listed in the release archive's documentation; review those as well.